**Two agents, one memory store, same time. Do they clobber each other in Claude Managed Agents?**

They don't. Anthropic states that multiple agents in Claude Managed Agents can work concurrently against the same memory store without overwriting each other. A store is where an agent's memories, which are kept as files, live, and stores can be shared across several agents with different access scopes. If you later need to know who contributed what to a shared store, all changes are tracked in a detailed audit log that identifies the agent and session a memory came from. Built-in memory was released in public beta on the Claude Platform.